Whenever a familiar supplier sends new paper, contracts manager Hana digs through old records to learn what her company agreed to last time. She also keeps renewal dates by hand and files review memos herself.

Connecting a contract lifecycle management (CLM) system to the Commercial Counsel plugin in Anthropic's claude-for-legal repository addresses each of these chores. With a CLM connected, the plugin gains three abilities:

1. Reviews check for prior agreements with the same counterparty.
2. It can bulk-load the renewal register, which is its record of cancel-by deadlines.
3. It can create records with review memos attached.

The plugin ships with an Ironclad connector for contract lifecycle management, configured in `.mcp.json`. The bulk load matters for Hana's renewal dates, because renewal tracking only knows about contracts reviewed through the plugin or bulk-loaded from the CLM.